Kenji runs the platform team for a data analytics startup. His main wish is that shell commands run by Claude Code stay confined, and that individual developers cannot set their own permission rules.

The example file `settings-bash-sandbox.json`, found in the `examples/settings` folder of the anthropics/claude-code repository, addresses both points. It requires the Bash tool to run inside a sandbox, and it blocks user- and project-defined permission `allow` / `ask` / `deny` rules.

Kenji should notice what it omits. Unlike `settings-lax.json` and `settings-strict.json`, the other two files in the README's comparison table, it does not disable `--dangerously-skip-permissions` and does not block plugin marketplaces. If he wants those limits too, the README suggests merging snippets from the examples. The file is a community-maintained snippet that may be unsupported or incorrect, and the correctness of the final settings is his responsibility.